**A teammate sent one new sentence as a Bundle's `instructions`, and the old paragraph vanished. What happened, and how do we blank it while we rewrite?**

The update worked as designed. In the Claude Tag API (beta, Claude Enterprise organizations only), the `instructions` value you send replaces a Bundle's text instead of being added to it. To keep the old paragraph, include it in the text you send. To leave the Bundle with no instructions, send an empty string, shown here with the Python SDK:

```python
client = anthropic.Anthropic()

bundle = client.beta.organization.claude_tag.bundles.update(
    "capp_011CZkZjLP1cWxj5EtMmdgbq",
    instructions="",
)
```

Either change applies everywhere the Bundle is attached, and only sessions that start after the update are affected.